Jonas commutes with his laptop. He has several Claude jobs going when it's time to catch the train, and he has been propping the lid open in his bag so nothing is lost.

Claude Code background sessions, the ones listed in agent view (research preview, `claude agents`), are preserved when the machine sleeps. Their processes resume on wake. The supervisor, a separate process that runs background sessions, reconnects to them and doesn't treat the time gap as idle. Session state also persists on disk through auto-updates and supervisor restarts.

So Jonas can close the lid and let the laptop sleep. Powering it off is the exception, because shutting down still stops running sessions. A session caught mid-response by sleep can come back unresponsive; opening it makes the supervisor restart its process.